**Q: A colleague may have revoked a certificate authority on our Claude Enterprise MCP tunnel, and now the proxy logs `tls handshake failed` constantly. How do I confirm it, and what then?**

Print the fingerprint of the CA that your install uses, and compare it with the **Certificates** list on the tunnel's page. An Owner or Primary Owner opens that page from **Organization settings > Tunnels** in claude.ai. The comparison shows whether the CA is active on the tunnel. When it isn't, Anthropic rejects the proxy's certificate on each request.

If the CA was revoked, or if it has expired, replace the tunnel's CA. If it turns out that your own CA was never added, ask an Owner to add it to the tunnel.